# Seat tiers in Claude for government

A Claude for government organization uses seat tiers to decide what its people can do with Claude. A **seat tier** combines two things: the set of Claude models a user may access, and the amount that user may spend in a given period. Each user sits on exactly one tier or is unassigned.

## Where tiers are listed

Organization owners work with tiers on the **Tiers** page, found at **People > Tiers** in the organization admin portal. The list shows the tiers available to the organization, and a switch below it adds the tiers on which the organization has no seats. A tenant administrator gets to this portal by choosing **Switch to org view** in the footer of the tenant view.

## Two kinds of tier

**Self-managed tiers** are the ones an organization creates for itself. No other organization can use them, and they carry no seat limit unless one is set. Usage on them draws from the credits in the billing account that the organization spends from. Requests from people on a self-managed tier are therefore refused while that account has no credits, or when the organization has reached a spend cap. The account should hold credits before anyone is placed on such a tier.

**Anthropic-managed tiers** are set up by Anthropic when an agency buys seats, so that agency has no need to create tiers. The organization cannot delete one or change what it allows, and its spend limits are not shown. Because these tiers do not draw from credits, people on them keep working even while the billing account is empty.